Plugging Claude into Apple's Foundation Models framework takes a provider conformance and a way to configure it: a model, a credential and optional server-side tools that run on Anthropic's infrastructure. The Claude for Foundation Models Swift package makes exactly that public. Beside the conformance, its configuration types are `AuthMode`, `ClaudeServerTool`, `ClaudeModel` and `ClaudeLanguageModel`. The package is in beta, so these APIs may change before general availability.

```swift
import FoundationModels
import ClaudeForFoundationModels

let model = ClaudeLanguageModel(
  name: .opus5_5,
  auth: .appAttest(clientID: "clid_..."),
  serverTools: [.codeExecution]
)
```